**I assumed Anthropic's retail guide treats AI as something stores will benefit from someday, not now. Is that how it frames things?**

No, it speaks in the present tense. The foreword of Anthropic's "The enterprise AI transformation guide for retail" says AI is already transforming retail operations, and it gives two examples. One is on the cost side: better demand forecasting reduces inventory carrying costs, meaning the expense of holding stock. The other is on the sales side: personalized experiences increase on-site conversion rates, meaning the share of visitors who go on to buy.